`pushMessages()` switches off the automatic append of the Claude PHP SDK's beta tool runner for the turn in which it is called, and for that turn only. Because the runner then adds nothing itself, the call has to carry both parts of the exchange: Claude's assistant message and the user message holding the tool results.

```php
$runner->pushMessages(
    ['role' => 'assistant', 'content' => $message->content],
    ['role' => 'user', 'content' => $toolResults],
);
```

`$message` is the current loop message, and `$toolResults` is the array of hand-built `tool_result` blocks.